Safe local paths for Claude Managed Agents (beta) session files are assembled from two IDs: the session's ID for the directory and the file's ID for the name. The value kept out of the path is the listed file's `filename`, which is untrusted. Printing it next to the real location records which saved file is which. In TypeScript, where `files` is the result of a session-scoped `client.beta.files.list` call:

```typescript
import fs from "fs";

fs.mkdirSync(`session_files/${session.id}`, { recursive: true });
for (const f of files.data) {
  if (!f.downloadable) continue;
  const resp = await client.beta.files.download(f.id);
  const outPath = `session_files/${session.id}/${f.id}`;
  fs.writeFileSync(outPath, Buffer.from(await resp.arrayBuffer()));
  console.log(`Saved ${f.filename} to ${outPath}`); // filename is only logged
}
```